**The leading `@` in `ant` request bodies and structured flags**

A leading `@` tells Anthropic's `ant` CLI, the command-line client for the Claude API, to swap a string for the contents of the file it names. The substitution happens in a JSON or YAML body on stdin and in a structured flag value, meaning a flag that takes an object in relaxed YAML or JSON. The reference should be quoted:

```yaml
system: "@./prompt.txt"
```

In those same two places, `\@`, unquoted or in single quotes, produces a literal at-sign. Some plain scalar flags, and some nullable strings nested in a stdin object, send the path as text.